In the Console, the session viewer displays Claude Managed Agents sessions that were kept after their runs finished. Those sessions are the record a developer consults when debugging what an agent did. A session removed with the beta SDK call `client.beta.sessions.delete(sessionId)` is gone permanently, and the debugging record goes with it. The default after a run is therefore to leave the session in place, and to archive or delete it only on the user's explicit request.